**Once a customer links their account through Claude's linked billing, do they end up paying for every Claude call our product makes for them? We'd like to cover one feature ourselves.**

They don't have to pay for every call. Linked billing on the Claude Platform, in beta as of its November 17, 2026 launch, lets the third-party platform decide on each request whether the platform or the end customer pays. You can pass Claude API costs on to customers, or you can cover some features yourself, by product or by instance. In your case, the platform could pay for the requests behind that one feature while the remaining requests are billed to the customer's linked Claude Platform organization.